**Worked example: reading one `ModelUsage` entry (TypeScript Agent SDK)**

A developer resumes a session, lets it finish and inspects the per-model statistics in the result message. One `ModelUsage` entry, keyed by a model alias, includes these illustrative values:

| Field | Value |
| :- | :- |
| `outputTokens` | 900 |
| `thinkingTokens` | 300 |
| `cacheCreationInputTokens` | 5000 |
| `cacheCreationEphemeral5mInputTokens` | 3000 |
| `cacheCreationEphemeral1hInputTokens` | 1500 |
| `costUSD` | 0.12 |
| `costBasis` | `"managed"` |

The other required numbers, `inputTokens`, `cacheReadInputTokens`, `webSearchRequests`, `contextWindow` and `maxOutputTokens`, are present as well.

1. **Output is 900, not 1,200.** The 300 thinking tokens sit inside `outputTokens`. `thinkingTokens` needs Agent SDK v0.3.257 or later and is absent until a turn runs on a Claude Code version that records it. If this session began on an older version, 300 is a partial count.
2. **Cache writes total 5,000, not 4,500.** The 5-minute and 1-hour fields (Agent SDK v0.3.311 or later) are already part of `cacheCreationInputTokens`, which is allowed to exceed their sum.
3. **The 0.12 is a client-side estimate.**
4. **A `modelPricing` table priced the latest request.** That is what `managed` means in `costBasis` (Claude Code v2.1.246 or later). `list` would indicate list price, and `unknown` would mean that neither matched the model ID.
5. **The alias may not be the ID that was priced.** The pricing lookup uses the ID in `canonicalModel` (Claude Code v2.1.218 or later), which can differ from the entry's key when that key is an alias or a provider-specific ID.